Knowing that a cloud provider offers mid-conversation effort changes for Claude does not settle whether a given model has them. Claude Opus 5.6, for example, is covered on Microsoft Foundry (hosted on Anthropic) but is not listed on Microsoft Foundry (hosted on Azure). The dependable constants are the API and the status: every listed platform delivers the capability via the Messages API as a beta. Model coverage has to be confirmed per platform and per hosting option. The feature in question is named per-message effort.